**Per-case fields: `cases[].name`, `score` and `delta`**

In the JSON result of Claude Code's `claude plugin eval`, each entry of `cases` describes one test case. `cases[].name` is the case name. `cases[].aggregates.score` is the mean score of the with-arm runs, those made with the plugin. `cases[].aggregates.delta` is the with-arm score minus the without-arm (no-plugin) score. The `delta` field is omitted when the case ran only one arm or when the arms aren't comparable.